# Checklist for plugin authors before handing a package to the release pipeline

Claude Enterprise organizations publish plugins and new versions through the Plugins API. These checks cover what an author controls in the package itself.

**Strip bulky, repetitive files.** Logs and data files are the common offenders. While content scanning is on, the API answers `400` with a `message` calling the files too repetitive if, together, they unpack to over 50 times the size of the archive that Anthropic stores. The multiplier is a limit Anthropic can change. Remove the file or cut it down.

**Know whether your top-level `SKILL.md` feeds the manifest.** The manifest lives at `.claude-plugin/plugin.json`. A `SKILL.md` at the top level contributes to it when its frontmatter declares plugin components under a manifest key, for example `commands` or `mcpServers`. In that case the server copies those keys into the manifest, together with `description`, `version`, and `license`.

**Do not expect `hooks` to move.** That key is the exception to the merge and remains with the skill.

**Check the lengths of borrowed text.** In the merge, the frontmatter `name` supplies the manifest's `displayName`, and only the first 64 characters survive. A `description` that comes from that `SKILL.md` keeps its first 500 characters.

**Put authoritative values in `plugin.json`.** Where both files set the same value, the one in `plugin.json` is used. Setting `displayName` and `description` there keeps the skill's text from being borrowed, though those fields are themselves limited to 64 and 500 characters.

**Measure the request.** An upload body larger than 200 MB is refused with `413`.